An IT administrator, Farid, is connecting Claude Code to his company's Slack through an MCP server (MCP is the open standard for linking Claude to outside tools). The server expects an OAuth client that was registered in advance, and he has the client ID and secret ready but no obvious place to put them.

Claude Code 2.1.30 (February 3, 2026) added pre-configured OAuth client credentials for exactly this case: MCP servers that don't support Dynamic Client Registration, the mechanism by which a client registers itself automatically. Slack was the example given.

Farid supplies his credentials when he adds the server, using two flags on the `claude mcp add` command:

- `--client-id`
- `--client-secret`

He needs 2.1.30 or later for these flags, and `claude --version` shows his installed version.